**Q: What goes in `environment_id` when creating a session on Bedrock? A name?**

It takes an ARN, not a name. In a create-session request for Claude Managed Agents on Amazon Bedrock (`POST /anthropic/v1/sessions`, beta API), `environment_id` is the ARN of the sandbox where the session's built-in tools run, and it is a required body field.

The value must start with `arn:` and can be up to 2048 printable ASCII characters long. It may not contain a space or a `#`. The pattern it has to match is:

```
^arn:[!-"$-~]*$
```

If you copy the ARN from somewhere else, check that no leading or trailing space came along, since a space does not match that pattern.